**I work on payments code. I heard Verity by Codacy blocks on any bug it suspects in that kind of logic. Is that right?**

No, the bar is higher than suspicion. The Claude marketplace listing for the Verity by Codacy plugin says that it applies formal verification to logic where the order of events matters, and it names payments and authentication as examples. The formal verification searches for the sequence of events that breaks your rule. According to the listing, "only a bug it reproduces on the real code blocks." A candidate bug from that search therefore has to be reproduced against your actual code before Verity treats it as blocking.